Developer API keys call Claude. Each one is a secret created in the Claude Console and sent with every request. They fit two cases best: tools that need a key, and servers where no identity provider is available. Outside those cases, check whether you need one at all, since Claude Platform has authentication methods that don't use a key. A Developer API key is also the wrong kind for managing an organization, which is the job of an Admin API key.